**Beginner with the Anthropic Python SDK. My script loops over `response.content` and prints the text. Where does handling for declined requests go, before or after that loop?**

Before it, with the loop moved into an `else` branch so it runs only when the request wasn't refused:

```python
client = anthropic.Anthropic()

response = client.messages.create(
    model="claude-opus-5-6",
    max_tokens=1024,
    messages=[
        {"role": "user", "content": "How do I prevent buffer overflows in C?"}
    ],
)

if response.stop_reason == "refusal":
    details = response.stop_details
    explanation = details.explanation if details else None
    print(explanation or "This request was declined.")
else:
    for block in response.content:
        if block.type == "text":
            print(block.text)
```

The `if details else None` guard covers missing details, and the `or` supplies default wording when there's no explanation. Partial output from a refusal is never printed, because only the `else` branch reads `content`, and it prints only blocks whose type is `"text"`.